**Optional key steps in EFS customer bucket setup**

Sending key setup instructions and adding the customer's key are both optional when a platform on Claude Platform sets up Enterprise Frontier Safeguards (EFS, in beta) for a customer who holds their own bucket. A platform can connect the bucket and create the linked workspace without doing either one. If the platform does add a customer key, that key is distinct from the bucket's key, and its protection begins only with data written once the key has taken effect.